A business development lead keeps hearing from partners that his company's markups feel hostile, even when the actual requests are modest. He wants to know why a swapped-out paragraph lands so badly.

Anthropic's commercial-legal plugin, in the anthropics/claude-for-legal repository, addresses this in its nda-review skill. According to the skill, replacing a clause wholesale signals "we threw out your drafting." It names three costs: the move is aggressive, it forces the counterparty to re-read the whole clause, and it discards the parts of their drafting that were fine.

The alternative is a surgical redline, meaning a narrow edit such as striking a word, inserting a phrase or restructuring a subclause. The skill says these edits signal "we have specific asks" and are faster to read, understand and accept. This is why it directs Claude toward narrow edits when marking up an NDA.